EU and US are the two data regions to choose between when connecting, and the right endpoint is the one for the region holding the user's data. Sign-in reuses a login the user already has, through OAuth, SSO or Google Social, though an admin decides which of those methods are allowed for MCP access. These are the connection rules for the Bronto connector, which links Claude to the Bronto observability data platform.